One tabletop gaming group can start its campaign assistant without trouble, but a second group starting on the same server has its job refused. Both groups draw on a shared file of world lore. The assistant is a Claude Managed Agents session in a self-hosted environment, where tools run on the developer's machine, and the lore is a memory store, a set of files persisted by Anthropic. The SDK worker, `EnvironmentWorker`, downloads each store to a directory under `/mnt/memory/` derived from the store's name, so both sessions need the identical path. The worker refuses a work item when something already exists there, which rules out mounting one store twice on one host at the same time. The remedy is a separate sandbox for each session. Launching a fresh container per claimed work item, with the poller staying on the host, provides that automatically.